**The redlining workflow in the docx skill**

The redlining workflow, defined in the docx skill of Anthropic's claude-agent-sdk-demos repository for document review, lets Claude plan comprehensive tracked changes in markdown before implementing them in OOXML, the XML of a .docx file. The skill flags as critical that all changes be implemented systematically. Its batching strategy groups related changes into batches of 3-10, which it says makes debugging manageable while maintaining efficiency, and each batch is tested before the next one begins.